Belvo MCP, the connector that lets Claude use a person's own financial information, is set up in two steps. The user adds Belvo as a connector in Claude and then links a first data source. Belvo's listing says this takes minutes: "Connect in minutes: add Belvo and link your first source." The user decides what to connect and can disconnect anytime.